mrpeasy-data is one of the components of the MRPeasy plugin for Claude. It is meant for any question, analysis or report that draws on data from a connected account in MRPeasy, a manufacturing ERP system. The topics that its description names include customer, manufacturing and purchase orders, inventory, low stock, shortages, costs, shipments and traceability.